Something on the frontend of the email agent has to name the stored data it relies on, lay out how that data appears, and optionally offer interactive elements that trigger actions. In the design of the email-agent demo from the anthropics/claude-agent-sdk-demos repository, a TypeScript/React file does this work for a given UI state. The demo's UI State and Components Specification calls that React unit a component.